**Q: A friend at the gym keeps mentioning Hevy. What does it actually do?**

Hevy is a mobile app for tracking gym workouts. You use it to log what you did in a session: the exercises, the sets, the reps and the weights. It also lets you build workout routines and track your progress over time. Those three jobs (logging, routine building and progress tracking) are how Hevy's listing in the Claude marketplace describes the app. That listing also offers an "Add to Claude" option, which lets you use Claude to analyse your workouts, build programs and save them to Hevy.